**We run Claude Platform on AWS. Do I update a Workspace with the same `api.anthropic.com` URL and bearer key?**

No. On Claude Platform on AWS, the beta Update Workspace call goes to a regional host, `aws-external-anthropic.$AWS_REGION.api.aws`, and uses AWS SigV4 request signing. In curl, the `--aws-sigv4` and `--user` options handle the signing:

```bash
curl https://aws-external-anthropic.$AWS_REGION.api.aws/v1/organizations/workspaces/$WORKSPACE_ID \
    -H 'Content-Type: application/json' \
    -H 'anthropic-version: 2026-10-21' \
    --aws-sigv4 "aws:amz:$AWS_REGION:aws-external-anthropic" \
    --user "$AWS_ACCESS_KEY_ID:$AWS_SECRET_ACCESS_KEY" \
    -H "x-amz-security-token: $AWS_SESSION_TOKEN" \
    -H "anthropic-workspace-id: $ANTHROPIC_AWS_WORKSPACE_ID" \
    -d '{
          "display_color": "#6C5BB9",
          "name": "Workspace Name",
          "tags": {"env": "prod", "team": "platform"}
        }'
```

This POST request sends four headers by hand: `x-amz-security-token` with the session token, `anthropic-workspace-id`, `anthropic-version` and `Content-Type`. The Workspace being updated is the `$WORKSPACE_ID` in the path.